**Q: Our family PC has three Windows accounts. How should I set up Anthropic Sandbox Runtime there?**

Skip the profile read grant. The srt README says not to apply it on a computer where more than one person has an account, since the grant goes to a sandbox group shared by the whole machine and other users' sandboxed commands could read your listed profile directories. Install with `--skip-profile-grant` (`skipProfileGrant: true`). If the grant is already in place, remove it, with no sandbox session or command of yours running:

```
srt-win profile forget
```

The sandbox works without the grant.